**Switching a Claude Tag domain entry between allow and block**

Changing the `action` of a Claude Tag Bundle's domain entry, for example from allow to block, takes more than the new action alone: the request has to include `ports`, `methods` and `path_patterns` as well. Otherwise, omitted fields keep their current values, including those within `match`, the description of which requests the entry covers. The entry's identifier stays the same. These edits go through Update Bundle Domain, a POST endpoint in the beta organization part of the Claude API:

```
POST /v1/organizations/claude_tag/bundles/{bundle_id}/domains/{domain_id}
```